**The ways auto mode falls back in Claude Code**

Auto mode is the Claude Code permission mode in which a classifier model reviews Claude's actions instead of the user. Sometimes auto mode can't approve what a session wants to do, and Claude Code's response depends on the reason. There are five cases.

The first is a single blocked action. Claude Code can show a notification, and it records the action on the **Recently blocked** tab of `/permissions`. From that tab the user can approve the action so that Claude may retry it.

The second is repeated blocking. After 3 blocks in a row or 20 blocks total, auto mode pauses and Claude Code goes back to prompting the user. Approving the prompted action resumes auto mode.

In the third case the classifier produces no verdict. This happens when a safety check separate from auto mode refuses the classifier's own request, or when the classifier's response doesn't parse. Claude Code blocks the action, but unlike an ordinary block, this one doesn't appear under **Recently blocked**.

The fourth case applies under server-side classifier review. When the server repeatedly responds with no safety verdict, Claude Code can stop the turn.

The last case is caused by the user. Switching permission modes while a classifier check is still pending makes Claude Code discard a verdict that the new mode wouldn't have requested. The user is prompted for approval instead. If the new mode is `dontAsk`, a mode that denies calls that would otherwise prompt, the action is auto-denied.